Error handling for Claude API spend controls should expect more than one status code. Claude Code requests can get a 429 with a `retry-after` header when they exceed the limit of the Claude Code workspace, because that workspace's limits have a separate check. Otherwise, an HTTP 400 `invalid_request_error` that names a time when access resumes is the sign of a spend limit the organization set for itself. There is no need to wait for that time if someone raises the limit or removes it.